`npm run create-slides` runs the slide-generating agent in Anthropic's Eval-Driven Agent Development workshop. Given a task name such as `technology`, it runs that one task, and given `--all`, it runs every task:

```bash
npm run create-slides -- technology
npm run create-slides -- --all
```

The workshop's `src/create-slides.ts` script starts a Claude Managed Agents session and downloads the resulting pptx, which is the slide deck file that the agent produced.